# Troubleshooting: an Agent Skill works on claude.ai but fails on the Claude API

**Symptom.** An Agent Skill whose scripts depend on a package behaves correctly on claude.ai. Used through the Claude API, the same Skill cannot install that package or download something that it needs.

**Cause.** On both platforms, Skills run in a code execution environment that offers filesystem access, bash commands and code execution. The limits of that environment differ by platform:

| Platform | What a Skill can do |
|---|---|
| claude.ai | Install packages from npm and PyPI, and pull from GitHub repositories |
| Claude API | No network access and no runtime package installation |

Any step that installs a package while running, or that pulls from a GitHub repository, works only in the first row.

**Fix.**

1. List every package that the Skill requires in `SKILL.md`, its main instruction file.
2. Check each one against the Code execution tool documentation to verify that it is available. On the Claude API, a missing package cannot be added at runtime.
3. Where the Skill was fetching reference material over the network, bundle that material in the Skill's directory. Size is not a context concern, because reference files, data and documentation use no context tokens until Claude actually reads them. Complete API docs, long example sets and large datasets can all be included.

Bundled files are opened on demand with bash Read tools. Only the `name` and `description` from each Skill's YAML frontmatter are placed in the system prompt at startup.